**Q: I'm writing my very first MCP proposal and I'm stuck on something silly. The file name needs a number, but I don't have one yet. What do I call the file?**

Use `0000` as a placeholder. In the workflow that SEP-1850 set out (accepted 2025-11-28) for Model Context Protocol (MCP) proposals, called SEPs, the author's first step is to draft the proposal in the specification repository at:

```
seps/0000-{slug}.md
```

The second step is to open a pull request that contains the draft SEP along with any supporting materials. You can't know the real number before then, because a SEP's number is always the number of the pull request that introduces its file. Once GitHub has assigned that number, you replace the `0000`.